**I've found the prompt a user sent to Claude for Excel in our OpenTelemetry data. Where do I see what Claude actually tried to do in the workbook, and whether the user had to approve it?**

Take the trace ID from that turn's `agent.query` span, the root span that holds the prompt, and collect its `agent.tool_execution` descendants in timestamp order. Three attributes on them answer your question:

- `tool.input`: what was attempted.
- `tool.output`: the result.
- `tool.accept_decision`: whether the Claude for M365 add-in required approval before the tool started.

That last attribute describes only the start of the call. Tools recorded as `deferred` or `auto_accept` can still ask during the run. The same walk applies in Claude Enterprise and direct-provider deployments.